**On-call runbook: alert routing for Claude code execution failures**

This runbook sorts failures from the Claude API code execution tool by where they appear. The routing column is our team's own policy.

**Step 1: Did the request itself return an error while referencing a container ID?** Check the container's age. Containers expire 30 days after creation, and an expired one can't be restored. Resend the request without the `container` parameter to get a new container.

**Step 2: Does a tool result block hold an error?** Its `content` will have an error type, such as `bash_code_execution_tool_result_error`, and an `error_code` field.

| `error_code` | Raised by | Meaning | Routing |
| --- | --- | --- | --- |
| `unavailable` | All tools | Tool is temporarily unavailable | Dashboard |
| `too_many_requests` | All tools | Tool usage rate limit exceeded | Capacity owner |
| `execution_time_exceeded` | All tools | Call ran past the maximum execution time | Feature owner |
| `invalid_tool_input` | All tools | Invalid parameters provided | Feature owner |
| `output_file_too_large` | bash | Command output exceeded the maximum size | Feature owner |
| `file_not_found` | text_editor | File doesn't exist (view or edit) | Feature owner |

"All tools" means both sub-tools, `bash_code_execution` and `text_editor_code_execution`. Services that use programmatic tool calling have an extra time limit of 90 seconds of wall-clock time per REPL cell.

**Step 3: Is there no `error_code`, yet the output is wrong?** Look inside `bash_code_execution_result`. A command that executed and failed is reported there, with a non-zero `return_code` and its error messages in `stderr`. An alert that watches only `error_code` never fires for these failures, so we count non-zero return codes as a separate metric.